**Tunneled Claude connector at `https://docs.abc123.tunnel.anthropic.com/mcp`. Which auth hostnames work for auto-connect?**

That connector's tunnel domain is `abc123.tunnel.anthropic.com`. With Enterprise Managed Auth (auto-connect without OAuth consent, on Claude Team and Enterprise plans), the outcome depends on the hosts of `issuer` and `token_endpoint` in your authorization server metadata.

Claude signs users in when:

- both are on `docs.abc123.tunnel.anthropic.com`
- both are on `auth.abc123.tunnel.anthropic.com`

Claude refuses the sign-in when:

- both are on another tunnel, such as `auth.xyz789.tunnel.anthropic.com`
- `issuer` is on `auth.abc123.tunnel.anthropic.com` but `token_endpoint` is on `auth.example.com`
- `issuer` is on `auth.example.com` or `auth.example.corp`, whichever host the token endpoint uses

The authorization server can therefore have a different hostname from the MCP server, provided that both values stay on the connector's tunnel domain.